Whichever sandboxing platform hosts your code, Anthropic's instructions for building a Claude Managed Agents worker apply to it. The worker executes an agent's tool calls in a self-hosted sandbox, a beta feature. For some platforms a second reference exists, published by the provider. Modal, E2B, Vercel, Namespace, Daytona, and Cloudflare have one, as do Superserve, Blaxel, Fly.io, GKE Agent Sandbox, and AWS Lambda MicroVMs, for a total of eleven platform guides.